**An error-free Console doesn't prove you are within the limits**

Looping over a long list of workspaces to attach a Google Cloud Storage bucket can leave you with missing data and nothing in the Claude Console to flag it. The same outcome is possible when you add buckets beyond the first. Anthropic caps how many of each you can have in Enterprise Frontier Safeguards (EFS), a beta, so raise either plan with your Anthropic account team before you select the bucket in the Console or attach it through the Admin API.